**Q: If the MCP Transports Working Group agrees on a spec change, is it done? What about breaking changes?**

Agreement inside the group is only the first step. For an additive change to the Model Context Protocol (MCP) specification, the Transports Working Group must reach consensus, and then Core Maintainer approval is needed. A breaking or fundamental change follows the same path of WG consensus and Core Maintainer approval, with wider review required on top. The group also cannot enlarge its own remit, because expanding its scope requires Core Maintainer approval. By contrast, technical design within the existing scope is decided by WG consensus.